**A limit warning that looks like being cut off**

On Claude Pro, Max, and Ultra plans, a notification warns that the session limit or one of the weekly limits is near. It can linger just as billing changes over to pay-as-you-go usage credits, giving the impression that access has ended. Sending another request settles the question: if usage credits are turned on and the account has funds, the request is processed and the text of the notification becomes "Now using credits."